Some expense receipts plainly pass or fail a policy, while others cannot be settled cleanly. The Gate expense-approver example, one of the Claude Managed Agents cookbooks in Anthropic's claude-cookbooks repository, separates these cases by giving its agent two custom tools. As the agent checks each receipt against the policy, ambiguous ones go through `escalate()`. Receipts whose outcome is clear, whether that outcome is an approval or a rejection, go through `decide()`.